**tres-rollup-rules and the TRES Finance plugin**

tres-rollup-rules is one of the skills in the TRES Finance plugin, the official TRES Finance plugin for Claude Code. The plugin as a whole covers blockchain accounting workflows, ledger management and transaction analysis, and this skill handles sub-transaction rollup rules, which consolidate repetitive transactions into aggregated entries. It has one stated dependency, given in its compatibility field:

```yaml
compatibility: "Requires TRES Finance MCP connector"
```